**We have no playbook. What will the commercial-legal interview ask about liability, indemnity and data?**

Without an existing playbook to read, the cold-start interview of the commercial-legal plugin (Anthropic's claude-for-legal repository) asks directly. On limitation of liability, it wants your standard cap (12 months fees or a fixed dollar amount, for instance), the carveouts you accept, and what you have walked away from. It names confidentiality, IP indemnity and gross negligence as typical carveouts to confirm. On indemnification, it asks about mutual versus one-way, whether IP infringement indemnity is a must-have, and any indemnity you categorically refuse. On data protection, it asks whose DPA you use, whether SOC 2 applies to all vendors or just those touching customer data, and whether subprocessor approval rights are blocking or notification.